**Running an MCP App scaffolded by `create-mcp-app`**

An MCP App (an interactive UI application for the Model Context Protocol) that an AI coding agent scaffolded with the `create-mcp-app` skill is run with three npm commands in sequence.

macOS/Linux:

```bash
npm install && npm run build && npm run serve
```

Windows PowerShell:

```powershell
npm install; npm run build; npm run serve
```

You might need to make sure that you are in the app folder before running these commands.